**Cleaning up old environments: I archive first, delete later. Which webhooks should I expect, and can I watch work items too?**

Expect one event per real change. In Claude Managed Agents (beta), archiving an environment emits `environment.archived`, and archiving it a second time emits nothing. The later delete emits `environment.deleted` even though the environment was already archived; treat that event as final, because no object is left to fetch. The other two environment webhooks are `environment.created` and `environment.updated`. The latter needs at least one changed field, so a no-op update is silent. Work items can't be watched this way: an environment's work items emit no webhook events.